**Q: I assumed Claude Code always asks before putting anything on claude.ai, but it published an artifact with no permission prompt. Bug?**

It's intended behavior. Depending on your permission mode, a new artifact (a live page at a private claude.ai URL) that Claude publishes in response to a prompt you typed can go through with no permission prompt. The page stays private to you until you share it. Some publishes are still gated: outside `bypassPermissions` mode, certain cases need your approval, or the classifier's review if you're in auto mode. Examples include the first publish of each artifact in plan mode, a publish that declares runtime capabilities such as connector calls or file downloads, and changes to an artifact you shared publicly.